Users of Hannah's tutoring app complain that they "stare at a blank screen" after asking a question. Her dashboard records only how long the whole reply from Claude takes, and she cannot tell whether the complaint is about the wait before anything appears or about the total duration.

The measurement she is missing is time to first token (TTFT). The Claude documentation used in the July 2, 2024 Claude Cookbook guide on retrieval augmented generation described TTFT as one component of overall latency. It measures specifically the time taken to generate the first token of a response, and so it is a part of latency and not another name for it. Hannah should log TTFT as its own number next to overall latency. The blank-screen complaint concerns the start of the reply, which is the part that TTFT captures.